**First step to give Claude access to users' browsers on 3P**

To let Claude work in users' own Google Chrome or Microsoft Edge from Claude Desktop on third-party (3P), an admin starts on claude.ai. In **Organization settings** there is a page for the extension, titled **Claude in Chrome**, and the switch to turn on there is **Enable for your team**. The organization must be one that the Enterprise Admin Console manages, since Claude in Chrome isn't available to other 3P deployments.